**Short version, please: how do I shut down a self-hosted worker without losing work?**

For Claude Managed Agents (beta), do two things in order.

1. Confirm that SIGTERM and SIGINT actually cancel the worker. The `ant` CLI handles both signals already. An SDK `EnvironmentWorker` does not, so your code cancels it from a signal handler, or from the server's shutdown hook if it lives inside a webhook server.
2. Send SIGTERM and wait before any hard kill. The worker uses that time to end an in-flight tool call and to upload changed files to a memory store.

Both steps matter because a killed process runs no teardown. If the hard kill arrives before teardown has run, memory edits that had not synced are lost.